**Update and Repackage (data-context-extractor, Iteration Mode, Step 4)**

"Update and Repackage" is Step 4, the final step, of Iteration Mode in the data-context-extractor skill from the data plugin in Anthropic's anthropics/knowledge-work-plugins repository. Iteration Mode extends an existing company-specific data analysis skill with domain reference files. The step lists four actions for Claude: add the new reference file, update the "Knowledge Base Navigation" section of SKILL.md so that it includes the new domain, repackage the skill, and present the updated skill to the user.